**Q: I run a small legal team and I'm new to these tools. What kind of work is the Lawstronaut plugin for Claude meant to support?**

Three uses are named in the plugin's Claude marketplace listing: Lawstronaut is built for AI-powered legal research, compliance workflows and enterprise automation. In terms of activities, the listing says users can research, draft, automate compliance and build legal AI workflows with it. The plugin supports this work by connecting Claude to the Lawstronaut MCP, a Model Context Protocol server that provides legal data such as legislation, regulations, case law and regulatory guidance. The listing adds that the data behind these activities stays up to date as the law changes.